**Q: Typo in an email address. How do I cancel a Claude Console invite?**

Revoke it from the Members page. This requires the Admin role, since only organization Admins can manage invitations in a Claude Console organization.

1. Go to platform.claude.com/settings/members and find the mistyped entry. Newly invited users are listed there with a "Pending" badge.
2. Click the trash can icon to the right of that user.
3. A "Revoke invitation?" modal asks for confirmation. Click "Revoke" to finish.

To invite the right person, click "+ Invite" in the upper right corner of the same page, enter the corrected address, select a role from the drop-down, and click "Send Invites."